**Q: So Brex wants AI to decide every expense review, no humans at all?**

A: No, humans keep a role in the future Brex describes. In Anthropic's case study on Brex's use of Claude in Amazon Bedrock, David Horn, Brex's AI lead, gave an example of what the company is building toward. He pictured an AI with a deep understanding of a company's policies and SOPs (standard operating procedures), "so that all review and audit actions for clear-cut spend cases can be fully automated, escalating only the grey areas to humans for judgment calls." The split is between clear-cut and ambiguous spending: the AI would handle reviews and audits where the answer is plain, and people would decide the cases that call for judgment. Horn offered this as a picture of the future.